**Definition: indirect prompt injection**

Indirect prompt injection describes an attacker planting instructions in text that a tool later returns to Claude. The text originates outside the developer's control: tickets, emails, build logs and fetched pages are typical carriers. The planted instructions try to redirect Claude. On the Claude Messages API this can affect any tool, and it matters for async tools too, whose results may arrive long after the call.